Palmate is a plugin listed in the Claude marketplace. According to its listing, it lets a person use Palmate from inside Claude for three kinds of work. The first is reading: the user's chatbot projects, conversations and statistics. The second is running the user's WhatsApp templates and campaigns. The third is asking Palmate for changes, which are submitted in the form of change requests.